**I set up personal skills and settings under `~/.claude/` on my laptop. I assumed a Claude Code cloud session would pick them up too, but it doesn't seem to. Is something broken?**

Nothing is broken; this is how cloud sessions work. A Claude Code session running on your own machine reads your local CLAUDE.md, your settings, and your skills. A cloud session runs in a cloud sandbox and begins from a fresh clone of your repository, and it does not read the `~/.claude/` directory on your machine. That is why the skills and settings stored in that directory on your laptop are missing from the cloud session.